**Q: I already have a connector called `tickets` in Claude for Government. If I add `Tickets` with a capital T, I'll get a second, separate one, right?**

No. Adding a connector whose name is already used at your level replaces the existing one, even when the capital letters differ. `Tickets` would take the place of `tickets`, and the old tool policy would be replaced along with it. For a second connector, choose a different name, such as `tickets-archive`. The **Name** field accepts only letters a to z in either case, digits, hyphens and underscores. Capitalization does affect display, since Claude Desktop shows members the name with the capital letters you typed.